Pyvar Market Risk is a plugin listed in the Claude marketplace on claude.com. Its listing gives a count of 71 market-risk functions and names the areas they span: VaR (value at risk), ES (Expected Shortfall), stress, Greeks, P&L (profit and loss) attribution, backtesting, GARCH and FRTB SA/IMA. The listing page carries an "Add to Claude" link.